An operator at a freight brokerage is moving a self-hosted Claude Managed Agents deployment back to its previous release. She expects simply to start the old version on the existing database, so she plans to skip the step that stops old working files from being deleted, assuming it matters only when loading a backup.

That step belongs in every rollback. Idle cleanup, which deletes a session's `/workspace` files after a set idle time, can remove needed files after any database restore. A redeploy can turn into a restore, because the old release may refuse the migrated database.

She should turn cleanup off in the files of both the old release and the new one, so it stays off whichever release starts. The setting is `dispatcher.retentionDays` (changed to `0` wherever a sandbox values file sets it) on Kubernetes, and `CMA_SANDBOX_WORKSPACE_KEEP=0` on Docker Compose.